Halfway through pricing a rush job, a sales engineer hits a line with no labor figure on file and types "use X an hour for this quote", filling in a number he remembers.

In the Claude for Manufacturing plugin, `quote-build` is the quoting skill, and a rate given there, or anywhere outside step 10 of the `onboarding` skill, is not used for that run and not repeated back. The skill says the rate is not on file and offers the step 10 update, started by saying "update our labour rate". That update records the rate with a name and a date, and the recorded rate then prices every quote that follows.

The plugin's `secret-config.md` gives the reason: a rate used ad hoc is nobody's recorded number, and the next quote would not have it.